**Q: I'm new to Claude plugins. If I add Zapier for Sales, what pieces come with it?**

The Claude marketplace listing for Zapier for Sales shows six named components under "What's included": call-logging, lead-lookup, meeting-booked, new-lead-follow-up, proposal-tracking and sales-setup. Each covers one part of sales work through Zapier. call-logging records call summaries in the CRM, lead-lookup finds contacts, leads and deals, and meeting-booked acts on new bookings. new-lead-follow-up texts or emails new leads, proposal-tracking sends and tracks proposals, and sales-setup connects the CRM, phone and calendar. The listing also shows one more item, SessionStart, which runs when a session starts.